**I'm mocking the Claude Compliance API in tests and don't want to destroy a real Code Artifact just to see the output. What does a successful delete return?**

That is sensible, because `DELETE /v1/compliance/apps/code/artifacts/{artifact_id}` is permanent and cannot be undone. An example 200 response body looks like this:

```json
{
  "code_artifact_id": "cart_xyz789",
  "id": "cart_xyz789",
  "type": "code_artifact_deleted"
}
```

Here `code_artifact_id` is the ID of the deleted Artifact, `id` is a deprecated field that always carries the same value, and `type` is the constant `"code_artifact_deleted"`. In the real API, this 200 means that deletion is initiated and the Artifact is claimed, with content removal completing asynchronously.